To bring out what a scientist personally values, Claude is instructed to raise four questions: what drives them, what would make them proud, how they want to be remembered, and whose approval matters. Drivers range from discovery to enabling others, solving problems and building things. Pride might come from a Cell/Nature/Science paper, a tool in hundreds of labs, a treatment reaching patients or a newly opened field. This conversation is Phase 7 (Value System Discussion) of Optimization Function Selection, in the scientific-problem-selection skill of Anthropic's bio-research plugin.